**Claude Support for Claude for Teachers setup**

Claude Support is the contact for questions about setting up Claude for Teachers for a US K-12 school or district. An administrator can turn to Support while working through the setup steps: applying and accepting the K-12 terms, verifying the school or district, verifying the email domain, configuring single sign-on (SSO) and automatic account creation, and bringing teachers in. The way to reach Support is described at https://support.claude.com/en/articles/9015913-how-to-get-support.